Before an agent can open cron-triggered sessions under an IAM role on Claude Platform on AWS, three parties need permission. Whoever assigns the role to the agent needs `iam:PassRole` on it, and managed policies do not supply that. The role needs `sts:GetWebIdentityToken`, `sts:TagGetWebIdentityToken` and `aws-external-anthropic:CreateSession`. The service principal `aws-external-anthropic.amazonaws.com` must be allowed `sts:SetSourceIdentity` and `sts:AssumeRole` in the trust policy. Together these are the IAM requirements for Managed Agents scheduled deployments (beta).